The hierarchical command structure nests subdirectories such as `ci/`, `deployment/` and `management/` inside a Claude Code plugin's `commands/` directory. The plugin-structure skill's `component-patterns.md` reference recommends it for 20+ commands, multi-level categorization or complex workflows. It warns that Claude Code doesn't support nested command discovery automatically, so each subdirectory must be listed as a custom path in the plugin manifest:

```json
{
  "commands": [
    "./commands/ci",
    "./commands/deployment",
    "./commands/management"
  ]
}
```